# Review comments on a Claude apps gateway rollout plan

The plan under review tries to cut background requests from developers' Claude Code CLIs:

```text
1. Set CLAUDE_CODE_DISABLE_NONESSENTIAL_TRAFFIC=1 on developer machines.
2. Expect step 1 to stop the official plugin marketplace download.
3. Put marketplace settings in the gateway policy only.
4. Let the gateway control CLI updates.
```

**Step 1 is incomplete.** The CLI keeps sending WebFetch hostname checks and version checks to Anthropic unless both `CLAUDE_CODE_DISABLE_NONESSENTIAL_TRAFFIC=1` and `skipWebFetchPreflight: true` are set. Add the second setting.

**Step 2 rests on a wrong assumption.** Marketplace requests have separate off switches, and they leave from the developer's machine without touching the gateway. At the first interactive terminal session, Claude Code registers `claude-plugins-official`, trying `downloads.claude.ai` and then cloning from `github.com` if that fails. The variable in step 1 leaves this registration running. Use a `blockedMarketplaces` entry for the marketplace, a `strictKnownMarketplaces` allowlist without it, or `CLAUDE_CODE_DISABLE_OFFICIAL_MARKETPLACE_AUTOINSTALL` set to `"1"` in the managed `env` block.

**Step 3 misses the first start.** The registration can happen before the developer signs in, at a point when the machine has no gateway policy. Keep the setting in the policy's `cli` or `code` block, and duplicate it in client-side managed settings.

**Step 4 needs replacing.** Update checks are not part of gateway traffic. Pin the CLI version through your own distribution, and set the `DISABLE_UPDATES` variable to `1` to block the CLI's updates.